**Q: When JAKALA compared AI models, did it really score them on whether they'd admit to not knowing something?**

It did. JAKALA, a Milan-based data and AI company, called that criterion "safe failure": whether a model would admit uncertainty rather than fabricate an answer. The team also graded each candidate on factual reliability, instruction-following across long agentic chains, and latency and cost per task.

According to Anthropic's case study, JAKALA tested leading frontier models on representative workloads of three kinds: documents and prompts running up to 200,000 tokens, multi-step agents that had to call JAKALA's internal APIs, and synthesis work that demanded the right tone, factual accuracy, and auditability all at once. JAKALA chose Claude after this evaluation.